Because a missed court deadline has malpractice consequences, an agent's calculated date should not go straight onto a calendar. A licensed attorney first checks it against the controlling local rule, the standing order and the case management order, and only then dockets it. This division of labor, in which the agent recommends and the attorney confirms and books the date, is the warning Anthropic's anthropics/claude-for-legal repository attaches to its `docket-watcher` managed-agent template, whose README describes computed deadlines as leads rather than calendar entries.